Jun subscribed to Claude Ultra three days ago, partly because a friend said the plan helps pay for building with Claude in code. He has a recipe-scaling app ready to test, yet he can't find anything to claim in his billing settings.

Jun is looking for the monthly API credits for the Claude Platform, and he is simply early. New subscribers can claim them only once they've been on an eligible plan (Max, Ultra, or Team) for seven days, so he has four days left to wait.

A second condition applies when he claims: the Max, Ultra, or Team subscription must be active and in good standing. With both conditions met, Jun opens claude.ai in a web browser, goes to Settings > Billing, and selects "Link organization" in the API credits section.